A solo founder has four jobs for Claude Code on her Mac: fill in a web form, pull records from a service with an API, run shell commands with restricted file and network reach, and test her native app. She planned to let Claude take over the mouse for everything.

Only the last job calls for computer use, the broadest and slowest of Claude's ways to interact with apps. The other three have closer fits. Claude in Chrome provides browser automation for web-based tasks, which covers the form. MCP connects Claude to structured tools and APIs, so an MCP server for the service covers the records. Sandboxing isolates the filesystem and network access of Claude's Bash tool. Computer use differs from the sandboxed Bash tool: it runs on her actual desktop with access to the apps she approves.